**Q: The mcpdo daemon checks my token, fine. But what stops a rogue process from posing as the daemon and collecting whatever my commands send?**

Authentication in the MCP Inspector v2 mcpdo tool runs in both directions. Each `mcpdo` command, before it sends anything, requires the background daemon (`mcpdod`) to prove that it holds the same token as the command. The proof is a `hello` challenge, and it takes place on each connection to the daemon. A process that impersonates the daemon on its endpoint, whether the Unix socket on macOS and Linux or the named pipe on Windows, receives no credentials, because the command sends nothing until the challenge has been passed.